Reviewing summarized reasoning, comparing repeated runs of one prompt, feeding an output into a follow-up prompt, and confining answers to provided documents are four ways to fight false or context-contradicting text from Claude. Anthropic labels them chain-of-thought verification, best-of-N verification, iterative refinement and external knowledge restriction, and classes them as the advanced techniques against hallucination. Permitting "I don't know," grounding responses in direct quotes and verifying with citations make up the other group, the three basic strategies. Critical information still needs validation under either group.